**Q: Our test site is served over plain http:// and the Zoom Cobrowse SDK never loads. What's going on, and how am I supposed to develop locally?**

The Zoom Cobrowse SDK does not load on HTTP sites, which explains the failure and means production must use HTTPS. For development, the `zoom-cobrowse-sdk` skill in the partner-built Zoom plugin for Claude recommends two options. The first is to use a loopback host, an address that points back to your own machine, for local HTTP testing. The second, if required, is to run a local HTTPS endpoint with a trusted or self-signed certificate. Those two options are meant for development; the live site needs HTTPS.